`~~knowledge base`, a placeholder in Anthropic's product-management plugin, stands for the knowledge base tool a user connects. Notion is the MCP server the plugin includes for this category. The connector table in the plugin's CONNECTORS.md, part of the anthropics/knowledge-work-plugins repository, lists Confluence, Guru and Coda as other options.